Claude Code through a third-party (3P) API, meaning Google Vertex only, with standard retention can access Covered Models such as Claude Fable 5, which require 30-day data retention. It is not an Eligible Service under Anthropic's Business Associate Agreement (BAA), because that BAA doesn't apply to services purchased through a third-party cloud provider. For questions about coverage on these platforms, customers contact both their cloud provider and their Anthropic account team.